**`This message went without your MCP servers` in Claude Desktop**

`This message went without your MCP servers. If you need them, send it again once they're connected.` appears in an SSH remote session when the engine (Claude Code on the host) doesn't get the user's local MCP servers in time. With Claude Desktop 4.4212.0 or later and the device's OpenSSH client, the first message can wait up to ten seconds, showing `Setting up your MCP servers on <host>…`, for servers added under **Settings > Developer**. The user should wait until Claude finishes responding before resending the message.